One spending commitment can cover both Claude and partner products for enterprise customers who are eligible. Such a customer may direct a portion of its committed Anthropic spend to a partner's solution, whether it is buying something new or expanding with a platform it already uses. Anthropic described this option on November 4, 2026, and it applies to partner solutions on Claude Marketplace.